**We have an in-house test runner. How would a Claude Managed Agents agent learn that it exists and what to pass it?**

Declare it as an entry with `type: "custom"` in the `tools` array of `client.beta.agents.create`. In TypeScript:

```typescript
{
  type: "custom",
  name: "run_tests",
  description: "Run the test suite",
  input_schema: {
    type: "object",
    properties: {
      test_path: { type: "string", description: "Path to test file" },
    },
    required: ["test_path"],
  },
  permission_policy: { type: "auto" },
}
```

The `name` and `description` identify the tool and its purpose. The `input_schema` is an object schema with one property, the string `test_path`, which is marked required. On a custom tool, `permission_policy` sits directly on the entry, and this example sets it to `auto`.